A company choosing charities for a workplace giving program can ask Claude to identify candidates. The request might read, "Find verified nonprofits focused on STEM education for workplace giving programs". Claude's role is research, and any donation is made on the nonprofit's own website. This corporate giving use is served by the Benevity connector, which users on paid Claude plans can enable.